An organization on a Team or Enterprise plan that wants to stop Claude from working in Slack can shut off Claude Tag with a single control. Direct messages are turned off at the same time, which matters if members rely on them. The control sits among the organization-wide settings at the top of `claude.ai/admin-settings/claude-tag`, and it is the switch labeled **Enable Claude Tag in Slack**.